`memories.retrieve` takes the memory's ID as its first argument and the store's ID as the keyword `memory_store_id`, and returns one memory from a Claude Managed Agents memory store (public beta). A memory is a single text file, and its text is in `mem.content`. The method defaults to `view="full"`, so content is included without asking, and `view` matters mainly on list endpoints. In the Claude API Python SDK:

```python
mem = client.beta.memory_stores.memories.retrieve(memory_id, memory_store_id=store.id)
print(mem.content)
```